A hobbyist building a personal coding assistant finds that every session he starts gets stopped at once, with one blunt capitalized word in the server log. He is the only person using the setup.

In the anthropics/claude-quickstarts Daytona demo, this happens when a work item arrives with no per-session secret, since some self-hosted environments do not issue them. `daytona_webhook.py` force-stops such an item and logs `REFUSED`. To run it anyway, he can set this on the host:

```sh
export ALLOW_ENVIRONMENT_KEY_IN_SANDBOX=true
```

The environment key then goes inside the Daytona sandbox, which also restores skill downloads. The agent runs arbitrary bash and can read that key, so the README says to do this only when every session in the environment trusts every other.